A hiking route planner limits its model in two ways: a ceiling on reply length and an overall token allowance for the job. Its developer assumed that both also restrain the stronger model that comments on route safety, but the logs show that commentary running as long as ever.

The commentary comes from the advisor tool on the Claude Messages API (beta, header `advisor-tool-2026-03-01`), which runs the advisor model as a separate sub-inference. The request's top-level `max_tokens` bounds only the executor's output, meaning the model that writes the route. Advisor tokens also don't draw from a task budget applied to the executor.

To cap advisor output directly, set `max_tokens` on the advisor tool definition, the entry of type `advisor_20260301` in `tools`. This is a Messages API option. Managed Agents, where `advisor` is set in the agent's `multiagent` block, has no `max_tokens` option for the advisor.